Is a Claude batch fully stopped the moment the cancel call returns? Not yet. In the Message Batches API, which processes Messages requests asynchronously, cancellation passes through an intermediate stage before it is finalized. No special waiting mechanism is needed: retrieve the batch periodically with the Python SDK, just as when waiting for regular completion, and stop once the status is `ended`.

```python
message_batch = client.messages.batches.retrieve("msgbatch_01HkcTjaV5uDC8jWR4ZsDV8d")
finalized = message_batch.processing_status == "ended"
```

Here `client` is an `anthropic.Anthropic()` instance. Until that check passes, a just-canceled batch shows the intermediate value, `canceling`.